To prove to `auth.claude.com` which app is calling, a back end using Sign in with Claude (Claude Platform, beta) can present a token from its own identity provider. Two fields carry it: `client_assertion_type`, with the value `urn:ietf:params:oauth:client-assertion-type:jwt-bearer`, and `client_assertion`, which holds a short-lived JSON Web Token. The token's audience is constrained. The app's **Client authentication** tab lists an **Expected audience**, and the JWT's `aud` claim has to equal it. This credential is called a client assertion.